A language tutor's app keeps a running conversation with Claude for each student. Its developer saved the identifier of an early reply and keeps attaching new questions to it, and those later requests are refused.

The app uses a Thread in the Claude Messages API, a conversation in which a request names the response it follows through `previous_message_id`. Each response can be continued only once. When `previous_message_id` names a response that already has a continuation, the API returns HTTP 400 with the error code `thread_already_continued`.

To fix it, the developer continues from the Thread's most recent response `id`. In practice the app stores the `id` of each new response as it arrives and sends that value as `previous_message_id` on the next turn, rather than reusing the older one.